A Claude Code plugin can have an install record and still lack its install directory. If `/plugin` reports `Plugin "<name>" not cached at <path>` and no repository `.claude/settings.json` is what enables the plugin, the goal is to download it again. The ordinary install command does that from your shell:

```shell
claude plugin install <name>@<marketplace>
```

Back in the session, run `/reload-plugins`. You can confirm the repair in the `/plugin` panel, where the **Errors** tab no longer has the entry and **Installed** lists the plugin.